`stream: true` and `client.messages.stream()` report a mid-stream connection drop differently in the Claude TypeScript SDK. A request made with `stream: true` surfaces the runtime's own error, for example `TypeError`, and that is what the code has to catch. A stream opened with `client.messages.stream()` surfaces `AnthropicError` instead. In neither case does `APIError` cover the dropped stream.